Does Claude Sonnet 5.6 search for a product label when a child's medicine came from a doctor's prescription? Its instructions reserve the lookup for other cases through the opening words "For a medicine that wasn't prescribed." For a prescribed one, the prescription label's dose stands and questions go to the pharmacist. Claude Haiku 5.5, Claude Sonnet 4.6, Claude Fable 5.1 and 5, Claude Opus 5.5, 5, 4.8, 4.7 and 4.6, and Claude Sonnet 5.5 and 5 are told to defer in the same way. These instructions live in each model's medication dosing block, the `<medical_guidance>` section of the system prompt.